`"max_tokens": 0` on a re-sent request gives a Claude prompt cache keep-alive its low price on Claude Fable 5.2, Claude Fable 5.1, Claude Mythos 5.2 and Claude Mythos 5.1.

```json
"max_tokens": 0
```

With that setting the request yields no output tokens, so none appear on the bill. It still reads the cached prefix, which restarts the entry's expiry timer. What remains to pay is one cache read, priced at 0.025x base input on these models. The request has to go out with `stream` off, and it isn't available with structured outputs or Batches.